Opus 5.6, Sonnet 5.6 and Fable 5.2 are three Claude models whose support for the browser and computer use SDK toolsets differs between the two AWS offerings. Claude Platform on AWS lists all three through the Messages API. Amazon Bedrock lists none of them. The toolsets are beta classes in the Python and TypeScript SDKs that send Claude's browser or desktop calls to a driver that the developer supplies.